Before approving a new tool for her company's developers, an IT administrator called Hana asks two questions. How does it sign in to the company's ticketing and wiki accounts, and what happens to the access rules she has already set up there?

The tool is Atlassian MCP, a plugin in the Claude marketplace that connects Claude Code to Atlassian Cloud products including Jira, Confluence and Compass. Its listing answers both questions. For sign-in, the integration uses OAuth 2.1 authentication. For access, it respects the user's existing Jira and Confluence permissions. Hana can record those two points in her review: a developer who connects an Atlassian Cloud account authenticates with OAuth 2.1, and the permissions that developer already holds in Jira and Confluence continue to apply.